A freelancer prototyping a recipe-planning assistant wants Claude to call an MCP server on her laptop. The laptop has no OIDC identity provider, and she left **Set up programmatic access** off when creating her tunnel.

MCP tunnels on Claude Platform (research preview) have a manual Docker Compose flow for this case. It is meant for tunnels created without that option, and for local development and testing. Its compose file has no `setup` service, so she does that work by hand:

1. Copy the tunnel domain and token from the tunnel detail page in the Claude Console.
2. Generate a CA and server certificate with `openssl` (1.1.1 or later).
3. Register the CA certificate in the Console.
4. Write `config/mcp-proxy.yaml` and `docker-compose.yaml`.
5. Run `docker compose up -d`.

Manual provisioning always begins with a tunnel created in the Console.